**Q: I switched my Claude Code session to another model from my phone. Do I lose the effort level I had saved?**

Not if the new model has no effort level saved. Claude Code 2.1.332 (November 25, 2026) changed model switches made from the Claude mobile app or from claude.ai so that they keep the effort level you saved for the previous model. The condition is that none is saved for the new model. For example, if you saved an effort level for your current model and then switch from the mobile app to a model with none saved, your earlier level carries over.